With a limited copier allowance and three groups of students in her economics class, Priya wants to know how much paper a tiered lesson will take before she asks Claude to adapt one.

For social studies lessons, the `k12-lesson-differentiation` skill in the anthropics/k12-teacher-skills repository sets page limits. The teacher document, which is the differentiation plan, runs a maximum of 3 pages. Each student worksheet runs a maximum of 2 pages. The skill produces a worksheet for each of three groups: Group A (below), Group B (at) and Group C (above), with the ids `worksheet_group_a`, `worksheet_group_b` and `worksheet_group_c`. Priya can plan on no more than 3 pages for her own copy and no more than 2 pages for each student, whichever group that student is in. These figures are ceilings, not required lengths.